**I'm mapping Anthropic Admin API responses onto our own data types, and the `principal` field on a retrieved API key is next on my list. What shape does it have?**

In the example `APIKey` object returned by the Admin API's Retrieve API Key endpoint (`GET /v1/organizations/api_keys/{api_key_id}`, which requires an Admin API key), `principal` is an object with a `type` and a `user_id`:

```json
"principal": {
  "type": "user_actor",
  "user_id": "user_01WxYzAbCdEfGhJkMnPqRsTu"
}
```

Don't reuse your `created_by` mapping for it. Both objects hold the same user ID in the example, but `principal` names the field `user_id` and has the type `"user_actor"`, while `created_by` names it `id` and has the type `"user"`.